**Sharing an Agent Skill with teammates**

Sharing an Agent Skill with teammates, and observing how they use it, is a way to address gaps in the author's own usage patterns. Along with watching, the author asks whether the Skill activates when expected, whether its instructions are clear, and what is missing. The answers are then incorporated into the Skill, whose instructions live in `SKILL.md`.